**Q: Who's responsible for the loop? If I prototype with `ant` or the TypeScript SDK, does anything run tools and keep the conversation going for me?**

With those tools, you are the one driving. The `ant` CLI, Anthropic's client SDKs, and Anthropic's libraries are all for calling the Claude API yourself: you send each request and you handle each response. If you would like the agent loop, tool execution, and runtime to be provided, move up a level to one of three products. Claude Code is an agentic coding tool. The Claude Agent SDK builds agents that run in a process you operate. Claude Managed Agents runs agents in Anthropic's managed infrastructure. All three supply the agent loop, tool execution, and runtime.